**Q: Half my day is copying chunks of Slack threads into a Claude chat window, getting an answer, and pasting it back for my team. Is there a less tedious way to do this?**

Yes, Claude Tag is meant for this situation. It lets you add Claude to a channel in a team workspace like Slack, where Claude follows the conversation as it happens. Because Claude is already in the workspace, you no longer have to switch back and forth to a separate Claude chat window, and you don't have to copy and paste messages to give it the context it needs. You make your request right from the channel. Claude Tag is available for Team and Enterprise accounts.